# Questions about accounts, tenants, and ownership in Claude Desktop imports

These answers apply to Claude Desktop connected to Claude for Government, which can import from Claude for Government Web (the web app) or from a zip file exported on another computer.

**Why does the web app import say my account does not match my organization?**
The sign-in used a different account or organization. Return to the dialog, click **Sign in** again, and choose your work account in the browser tab. The web app account's work email address must match the one on your account in Claude Desktop.

**What does "That export was made in another organization" mean?**
A zip file carries the ID of the tenant it came from as a label, and the import compares it with the tenant you're signed in to. The message appears when they differ. Select a zip file that was exported in your tenant.

**A colleague shared a project with me in the web app. Will the web app import bring it over?**
No. The web app import copies projects you created, and projects that other people shared with you can't be imported.

**Can I use the web app import for my claude.ai history or chats from another AI assistant?**
No. Nothing from claude.ai or from other AI assistants can be imported.

**Can our team set up the shared project again in Claude Desktop?**
Not as a shared project, because Claude Desktop doesn't have them. Teams that used one in Claude for Government Web need to replace it.